An IT administrator, Gareth, has approved a short list of domains for his company's coding agents, but developers keep adding their own. He asks one of them to flip a lock-down flag in the agent's Python code, and nothing changes.

The flag is `allowManagedDomainsOnly`, a `bool` in the Python Agent SDK's `SandboxNetworkConfig` that defaults to `False`. It is a managed-settings-only option: passing it through SDK options has no effect, which explains why this line did nothing:

```python
ClaudeAgentOptions(
    sandbox={"enabled": True, "network": {"allowManagedDomainsOnly": True}}
)
```

Gareth has to set it in managed settings instead. Once it is set there, Claude Code ignores `allowedDomains` entries (the domains sandboxed processes can reach without approval) and `WebFetch(domain:...)` allow rules that come from non-managed settings sources.